**Q: Our stack runs on AWS. Am I right that Anthropic's December 2026 AWS news was only about Amazon Bedrock?**

No, it covered two offerings. Anthropic's article dated Dec 2, 2026, titled "New ways to build with Claude on AWS", presented Claude Managed Agents for Amazon Bedrock, which is the part you remember, and also Claude via AWS AI Factories. Anthropic says the two give customers more choice in how they build agents and where they deploy Claude. The article appeared on Anthropic's Claude enterprise announcements page.